# Design note: a spreadsheet-building service on Claude Managed Agents

**Goal.** Users ask for a financial model as a spreadsheet, and an agent builds it. Each request runs in a Claude Managed Agents session with an outcome, which is a described end result that a grader evaluates against a rubric while the agent iterates.

**Maturity.** Outcomes have beta status whichever model the agent uses, so changing models is not a route out of beta. Requests use the required beta header, `managed-agents-2026-04-01`.

**Identity.** Where the agent needs a particular user's credentials, the service relies on vaults, the Managed Agents feature for authentication. Per-user credentials are registered through a vault at session creation, so that step sits in the code path that creates sessions.

**Live control.** The interface is built on the session event stream, which carries events from the application to the session and streams responses back. It also lets the service redirect or interrupt a session mid-run. The interface maps onto events as follows:

| Interface element | Event |
| --- | --- |
| Progress display | `agent.*` and `span.outcome_evaluation_*` |
| Extra guidance from the user | `user.message` |
| Stop button | `user.interrupt` |

Guidance is optional, since the agent proceeds toward the outcome unaided until it succeeds or has no iterations left.

**Follow-up requests.** A session supports one outcome at a time. For a second deliverable, the service waits for the terminal `span.outcome_evaluation_end` event and then sends another `user.define_outcome`.

**Session lifetime.** Because sessions are stateful, their transcripts stay in place until the service deletes them, and finishing an outcome is not a deletion.